**Q: We're designing one admin tool for two linked organizations, a Claude Console one for our API work and a Claude Enterprise one for claude.ai. Can I model the Admin API's objects identically for both?**

Only partly. The Admin API serves both kinds of Claude organization, but what it manages differs. In a Claude Console organization it covers members, workspaces and Developer API keys, the keys that call Claude. In a Claude Enterprise organization it covers members and groups, which connect members to custom roles.

Members are the overlap, and even there the roles differ: Claude Console has organization roles such as admin or developer, while Claude Enterprise has roles such as primary owner, organization owner or user. Plan workspace and key features for the Console side and group features for the Enterprise side.